When a Claude API reply contains tool calls, a Rust program has to find them, read their input and produce an answer for each one. The beta Anthropic Rust SDK has a method per job. Finding the calls is `reply.tool_uses()`, turning input into a typed value is `call.parse_input()?`, and wrapping the answer is `call.result(...)`.

```rust
#[derive(serde::Deserialize, schemars::JsonSchema)]
struct GetWeather {
    /// The city to look up
    city: String,
}

let results = reply
    .tool_uses()
    .map(|call| {
        let GetWeather { city } = call.parse_input()?;
        Ok(call.result(format!("It's sunny in {city}")))
    })
    .collect::<anthropic::Result<Vec<_>>>()?;
```